SEP-2596 (created 2026-04-17), the feature lifecycle policy of the Model Context Protocol (MCP), reserves a further SEP for cases that change the outcome committed to once a deprecation SEP is Final. It lists three: extending the deprecation window, restoring the feature to Active, and shortening the twelve-month floor for a security risk. A shortened window must still leave at least ninety days between the feature becoming Deprecated and its earliest removal. Removing the feature on schedule is not among these cases and needs no SEP.